**Q: Claude Code says my organization blocks the default model and won't start. Can't I just add the model to `availableModels` in my own settings file?**

That won't work. Your own settings files can't widen a managed `availableModels` or `deniedModels` list, so the change has to happen in your organization's managed settings. If you don't administer those, send the exact startup message to your administrator.

The administrator has two ways to fix it. One is to add a model that users can run to `availableModels`. The other is to narrow the `deniedModels` entries that block every fallback the Default option could step down to. The message names the setting that caused the block, which tells the administrator where to look.